**Finding the tool request when text comes first**

The first item of `response.content` may be text even when a Claude API response asks for a tool, as in the sample output of the Claude Cookbook's Python customer service agent (April 3, 2024, configured for `claude-opus-5-5`). The recipe therefore filters on each block's type:

```python
next(block for block in response.content if block.type == "tool_use")
```

Only the first match is returned by this `next` call. The selected block supplies the tool's `name`, its `input` and an `id` such as `toolu_019F9JHokMkJ1dHw5BEh28sA`, and its type is `tool_use`.